Claude Console includes a session viewer for Claude Managed Agents (beta). Its purpose is to show what an agent did in a session. It sits alongside other monitoring sources that answer different questions: webhooks such as `session.status_idled` tell you when a session needs attention, and the `evaluated_permission` field on tool-use events identifies calls the server denied or paused.